An engine programmer moves between a game project and a checkout of the engine's own source code. He doesn't want to open every Claude Code session by explaining that this is Unreal code and should follow Unreal's ways of doing things.

The Unreal Engine Skills plugin covers this with a SessionStart hook, a step that runs as a session begins. The hook auto-detects Unreal projects, and that detection includes engine source trees, so both of his working directories qualify. It then injects context so that Claude defaults to Unreal Engine (UE) conventions. The plugin's listing gives three examples of those conventions: UObject patterns, Slate UI, and UHT reflection.

Because detection is automatic, he does not have to state the project type himself. These conventions are defaults, and the plugin also supports project-specific Agent Skills that override its defaults for custom studio workflows.